# How to answer a waiting script: envelope and payload

During programmatic tool calling on the Claude API, code that Claude wrote runs in the code execution container (tool version `code_execution_20260120` or later) and waits when it calls one of your tools. Your reply has two parts to get right: the message around the result, and the string inside it.

**Step 1: confirm the caller.** A programmatic `tool_use` block carries a `caller` field such as `{"type": "code_execution_20260120", "tool_id": "srvtoolu_xyz789"}`.

**Step 2: validate the payload.** Your result reaches the running code as a string. It can contain any content, and snippets of code or executable commands in it might be processed by the execution environment. Ask where the data came from. If the tool fetched it from an external source or accepted it from a user, treat code injection as a risk wherever the output is interpreted or executed, and validate it before it is used.

**Step 3: send only results.** Build a `user` message whose `content` array contains the `tool_result` alone:

```json
{
  "role": "user",
  "content": [
    {
      "type": "tool_result",
      "tool_use_id": "toolu_01",
      "content": "[{\"customer_id\": \"C1\", \"revenue\": 45000}]"
    }
  ]
}
```

**Step 4: keep commentary out.** Adding `{"type": "text", "text": "What should I do next?"}` to that array makes the message invalid, even when the text comes last. The rule holds whenever programmatic calls are pending. It does not apply to regular client-side tool calls, where text may follow the tool results.